**The same long file requested twice**

Your logs may show Claude 4 and later models opening a large memory file and then asking for it again with a line range attached. A handler should be prepared for that second request. Claude's tool description states that text beyond a certain size is cut off in the display, and the threshold is files longer than 16,000 characters. The follow-up is a ranged read, meaning a `view` command with `view_range` set, sent through the Claude API memory tool and executed by your application.